**Prompt caching timings in a single-turn Claude API test**

Prompt caching in the Claude API stores prompt context so that later requests can reuse it. The Claude Cookbook tutorial published August 14, 2024 timed it with `claude-sonnet-4-5` and the text of Pride and Prejudice, about 187,000 tokens long. The non-cached call took 6.86 seconds. The first call with `cache_control`, the field that marks a content block for caching, created the cache and took 5.96 seconds. The second such call read from the cache and finished in 3.66 seconds, which was 1.9x faster than the non-cached call.